**I nulled a few `ctrl+x` sequences in Claude Code, yet pressing Ctrl+X still waits for a second key. Bug?**

That is the expected behavior. A chord is a space-separated keystroke sequence such as `ctrl+x ctrl+e`, and its first keystroke is the prefix. If you unbind only some of the chords on a prefix, pressing it still enters chord-wait mode for those that remain.

Claude Code frees the prefix for a single-key binding once every chord sharing it is set to `null` in `~/.claude/keybindings.json`. Contexts matter too: a chord in any active context keeps its prefix reserved, and each chord must be unbound in the context that defines it. For example, `ctrl+x ctrl+b` belongs to `Task`, so its `null` goes in a `Task` block, not a `Chat` block.